**Shift handoff note: encryption key on claude.ai still not added**

*Where things stand.* I tried to add our customer-managed encryption key (CMEK) for Claude Enterprise on claude.ai. The key lives in AWS KMS. Clicking **Add** returned:

```text
The encryption key couldn't be added.
```

*What that means.* Anthropic ran its check on the key and the check failed. The message is the same whichever service holds the key, so the cause has to be found among the verification failure causes for AWS KMS, Google Cloud KMS, or Azure Key Vault. For our AWS KMS key, the candidates are a wrong organization ID in the `org_uuid` condition, a workspace missing from a `compartment_uuid` condition, or access granted through IAM instead of the key policy.

*How to retry after the fix.* You won't need to retype anything. Click **Add key** again and the dialog box opens with the details I entered. Select the checkbox, click **Continue**, and finish with **Add**.

*What you will see in CloudTrail.* On Claude Platform and Claude Enterprise, each of Anthropic's key checks adds four expected access-denied errors to AWS CloudTrail. Verifying a key starts a check, attaching it to a workspace starts one, and so does simply viewing it on claude.ai. Expect more of these errors as you work.

*A warning about filtering.* The expected errors carry `Y21lay12YWxpZGF0aW9u` in `requestParameters.encryptionContext.associatedData`. Don't filter events out on that string alone, since any caller can set it. Also require `userIdentity.accountId` to be `915198916910` and `resources.ARN` to be our key's ARN.